**Setting a Claude Tag Bundle's instructions from PHP**

To change the instructions of a Claude Tag Bundle with Anthropic's PHP SDK, use Update Bundle. To see them, read the instructions returned on Bundle. Both capabilities date from 2026-11-16, when version 1.9.0 of `anthropics/anthropic-sdk-php` shipped. Creating and renaming Claude Tag Bundles came later, in version 1.25.0 (2026-12-22).